Marisol administers IT for an architecture firm. To track which servers employees have hooked their AI tools to, she circulates a spreadsheet and asks people to fill it in. It is always out of date, and it gives her no way to say no.

The Model Context Protocol (MCP) proposal SEP-990, created on 2025-06-04 and now Final, was designed with admins like her in mind. For enterprise admins, its extension enables visibility and control over which MCP servers are able to be used within the organization. The flow passes through the company's identity provider (IdP): the MCP client exchanges the user's ID Token there for a token called an ID-JAG, and the IdP evaluates policy at that step.

MCP clients opt in to this profile when necessary. Because SEP-990 omits later protocol changes, Marisol should check the current MCP specification and its changelog.